**My instinct is to blame our MCP server whenever Claude's request through our Claude Enterprise MCP tunnel fails. Is the server the right place to start?**

Start earlier in the path. A failed tunnel request has three points of failure, and you check them in this order:

1. The tunnel client's connection to Anthropic.
2. The TLS handshake between Anthropic and the proxy.
3. The proxy's routing to your MCP server.

Your server only comes into view at the third point, where the proxy logs either `request completed` with your server's status or a proxy error. Have the last 15 minutes of the tunnel client's log and the proxy's log open as you work through the list. For a research preview tunnel, this procedure applies only on release 3.0.0 or later.